Before tuning began, the manager of a community theater said that the greeting in her Claude-powered ticketing chatbot, written by the theater's founder, must stay word for word. Five rounds in, the developer notices that trimming the greeting lifts the eval score.

The edit does not go in. Eval hill-climbing (`/claude-api hillclimb`), which raises an app's score on a fixed eval through repeated change-and-rerun rounds, includes a scoping step before the loop starts, in which the user says what must not be touched. Those stated constraints outrank the number. A change that improves the score while violating one of them is not an improvement, however large the gain. The developer leaves the founder's greeting untouched and looks for gains in the parts of the prompt and codebase that the manager left in scope.